The `betas` parameter, found on beta methods of the Anthropic PHP SDK, is the way to send betas with a Claude API request. Use it instead of writing an `anthropic-beta` header yourself. The SDK's `extraHeaders` request option can add or replace headers in general, but `anthropic-beta` should not be set through it.